A team that wants every contributor to have the same Claude Code plugin marketplace doesn't need each person to add it by hand. The marketplace can be named in a settings file, either the repository's own or the managed settings an organization deploys, and Claude Code then registers any marketplace on that list that is new to it. People who open the repository (once they trust the folder), or everyone the managed settings cover, receive it this way. The key that holds the list is `extraKnownMarketplaces`.